Consistent auth/signature handling and role policy across native clients start on the server. When a team delivers the same Zoom Meeting SDK capability to Android, iOS, macOS and Unreal, it standardizes server-side signing and role policy one time, for every platform together. The partner-built Zoom plugin for Claude makes this step one of the typical flow in "Native Meeting SDK Multi-Platform Delivery."